An LLM student had only six documents to hand over during setup: a few syllabi and some class notes. Opening her profile afterward, she finds a notice near the top and asks why it is there. The cold-start-interview skill of the law-student plugin, part of Anthropic's claude-for-legal repository, adds a `> LIMITED DATA` note whenever fewer than 10 materials were shared across the interview. The note sits at the top of the plugin config, under the written-on date, and states the count: "This practice profile was written from [N] materials." In her case N is six. It also tells her how to sharpen the profile, which is to gather more outlines, graded essays or old exams and then re-run the interview:

```
/law-student:cold-start-interview --redo
```